**Q: I'm writing an admin tool that edits budgets on existing sessions. Which updates fail even when the payload is well formed?**

Three cases depend on the session's budget history and spend in Claude Managed Agents (beta), and each returns a 400 error:

1. The new `max_list_cost` is at or below the session's consumed list cost (its spend at public list rates). The message is `budget.max_list_cost must be greater than the session's consumed list cost`.
2. You add a budget to a session created without one.
3. You re-add a budget after it was removed.

For the first case, base the new cap on `usage.list_cost` and go a cent or more above it, since the reported value is rounded. Separately, a change is also rejected once the session's usage includes a model with no list price.